**Do I add top-level usage to the iterations, or use one of them?**

*Q: A Claude Messages API response with threshold compaction has token counts at the top of `usage` and again inside `iterations`. Which number is the billed total?*

A: Sum the `usage.iterations` array alone. Under threshold compaction (beta, `compact-2026-01-12`), top-level `usage.input_tokens` and `usage.output_tokens` add up only the non-compaction iterations and leave out the summarizing step. Suppose the `compaction` entry shows 180,000 input and 3,500 output tokens, and the `message` entry shows 23,000 and 1,000. The top level reports 23,000 and 1,000, while the request consumed 203,000 input and 4,500 output tokens. In Python:

```python
total_in = sum(i.input_tokens for i in response.usage.iterations)
total_out = sum(i.output_tokens for i in response.usage.iterations)
```

Base cost tracking and usage audits on these sums.